Uploading a PDF once with the Files API and then pointing Claude to it by `file_id` suits large or frequently reused documents. A developer working in Microsoft Foundry, where Claude's PDF support is stable, should check the deployment type before relying on that approach. The deployment type required there for `file_id` sources is the one named Hosted on Anthropic.